**Q: I'm brand new to Zoom Phone development. What are the basic ways my app can connect to it?**

The Zoom Phone reference skill `build-zoom-phone-integration`, in the partner-built Zoom plugin in Anthropic's knowledge-work-plugins repository, names three integration surfaces. The first is Smart Embed, which works through an iframe plus postMessage. The second is REST plus webhooks. The third is URI launch, using the schemes `callto`, `tel`, `zoomphonecall` and `zoomphonesms`. Choosing among them is step three of the skill's common lifecycle pattern. It comes after provisioning the account prerequisites and creating an OAuth app and scopes in Marketplace, and before capturing real-time events.